A newly appointed owner at a transit agency has two requests in Claude for Government. An analyst wants access to different Claude models and more usage, and a team lead wants to help manage the organization. He isn't sure whether one setting covers both.

They are two separate settings. A **seat tier** is a named level of access that determines which Claude models and usage limits a user gets, so the analyst's request is a seat tier question. A **role** controls whether a user can access the organization admin portal, so the team lead's request is a role question. If the tenant has automatic directory provisioning set up, the owner can drive both from the **Group mappings** page, mapping a directory group to a seat tier and, separately, to a role such as **Owner**.